Felix signs in to Claude Code with one account some days and another account on others. Whenever he resumes earlier work, a dialog says "This session belongs to another account", and he has dismissed it dozens of times.

Setting `CLAUDE_CODE_DISABLE_ACCOUNT_DIALOG` to `1` turns that dialog off in Claude Code v2.1.337 or later. Project and local settings can't carry it, because Claude Code ignores the variable there. He can set it in his shell:

```bash
export CLAUDE_CODE_DISABLE_ACCOUNT_DIALOG="1"
claude
```

Felix should understand the consequence first. Continuing a session that began under a different account or organization gives his current account that session's history, and the history includes the contents of files Claude read.